**No time to build an eval this sprint. Cheapest way to sanity-check a Claude API latency change?**

Compare outputs side by side. Take a sample of real inputs, run them through the old setup and the changed one, and read each pair of outputs together to see whether the answers shifted. This is a cheap check and does not replace an eval, so the timing results still carry the label "quality not checked" and count as directions. An unattended `/claude-api latency-optimize` run with a budget and no eval pairs its timing with the cheapest check the project allows, such as this one. When you have room for a proper eval, `/claude-api build-eval` builds it.